**Q: I shared a SharePoint file with a few people last month and lost the link. Can Claude look it up and paste the URL for me?**

Claude can tell you about the links, but the tool for this won't give you the URL. The local Microsoft 365 connector for Claude Desktop has a read tool called `sharepoint_list_sharing_links`, which lists the sharing links that a file has. For each link it reports what the link allows, who it works for, and when it expires. The link's address isn't returned. That makes the tool useful for checking whether your link is still valid and who can use it, but not for recovering the URL itself.